Troubleshooting a refused Admin API call during Amazon S3 setup starts with the full response body. The `ant` CLI prints all of it, and a failed call in an Anthropic SDK (Python and TypeScript, for example) carries all of it in the text of the error. For customer-owned storage requests in the Enterprise Frontier Safeguards beta, search that body for `error.details.error_code`.